**Q: When Claude drafts a quote with Anthropic's small-business plugin, it works from typical industry rates, doesn't it?**

A: No. The plugin, kept in the GitHub repository anthropics/knowledge-work-plugins, has a proposal-builder skill whose pricing method reference tells Claude to price from what that particular business owner has actually charged. It rules out a general estimate, an industry average and any plausible-sounding number.

The reasoning concerns checking. According to the reference, an owner who can see what a price was based on can sanity-check it in ten seconds. A number that appeared from nowhere cannot be checked, so the owner rebuilds the whole thing by hand, which is the work the skill was supposed to remove.